**`response.input_transformations` in the Python SDK**

`response.input_transformations` holds the array that the beta header `thinking-binding-controls-2026-08-01` adds to a Claude API response. This Python call to Claude Opus 5.6 uses adaptive thinking and `"drop_block"`, which drops blocks that fail the prefix check. It prints a count of 0, because a first turn sends no earlier thinking back.

```python
client = anthropic.Anthropic()

response = client.beta.messages.create(
    model="claude-opus-5-6",
    max_tokens=16000,
    thinking={
        "type": "adaptive",
        "block_binding": {"prefix_mismatch_behavior": "drop_block"},
    },
    messages=[{"role": "user", "content": "Is 221 a prime number?"}],
    betas=["thinking-binding-controls-2026-08-01"],
)

print(len(response.input_transformations or []))
```